Plan first, then execute: that is how a hot-air balloon operator's equipment assistant was designed. It writes a full list of lookups before seeing any data, so a surprise in the first record cannot change the second lookup.

Interleaved thinking on the Claude API fits better. The term means that Claude thinks again after each tool result. It happens inside one assistant turn, which can stretch over several requests. In Anthropic's Python inventory agent, `claude-opus-5-6` needs three requests for a question about product MUG-7: one asks for the product record, one for the supplier record, and one delivers the answer. Together they form a single turn.

The operator's loop sends `thinking={"type": "adaptive", "display": "summarized"}` along with `tools` on each request, appends `response.content` whole as the assistant message, and returns tool results until `response.stop_reason` is no longer `"tool_use"`.